`checkout`, set on the `github_repository` resource of a Claude Managed Agents (beta) session, decides which state of the repository supplies the agent's skills. When it names a branch or commit, skills in `.claude/skills` come from that branch or commit. When it is unset, they come from the default branch. C# and Go spell the field `Checkout`. The repository is scanned for skills once, as the session starts, so commits pushed while the session is running aren't picked up. Start a new session to load the updated skills.